A data engineer at a logistics company spends much of her week working out which datasets and AI artifacts exist on her company's data platform and keeping them in order. She uses Claude for other work and wonders whether an add-on exists for this job.

The Claude plugin marketplace on claude.com lists one called Knowledge Catalog. Its listing describes it in a single sentence: "Connect to Knowledge Catalog to discover, manage, monitor, and govern data and AI artifacts across your data platform". Those four activities match her needs, and the stated scope includes AI artifacts as well as data.

To take it further, she opens the listing at claude.com/marketplace/plugins/knowledge-catalog. The page has an "Install in" entry and a "View source" link for the plugin source, which she can read before deciding whether to install the Knowledge Catalog plugin.